Freeze is the step between Discover (staging) and Run (production) in the NVIDIA OpenShell policy reference at `managed-agents/self-hosted-sandboxes/openshell-policy` in anthropics/claude-quickstarts. The operator commits `policy.yaml`, sets `proposals: false` (the default), and restarts the reviewer, which reads `agentpolicy.yaml` only when it starts. The ceiling, a signed file giving the most network access one kind of agent may ever hold, is then narrowed to what Discover showed the agent needs, with room only for what it is expected to need next, and signed again. A ceiling much wider than the starting policy buys nothing in Run, where nothing can grow into it.